Could a relay that logs traffic see our access tokens, or a mix-up hand our requests to some other company? A dairy cooperative's developer raises both worries after linking Claude to the milk-collection planner.

An MCP tunnel in Claude Enterprise answers them with its TLS session, which covers a single hop: Anthropic to the cooperative's proxy. That hop carries the MCP (Model Context Protocol) requests and the credentials inside them. A system that merely forwards or logs it, such as Anthropic's content delivery network (CDN), can read neither the requests nor the credentials there. A routing fault can't deliver a request to another customer's proxy either.

Limits remain. An intermediate system can still drop traffic, and the CDN can read tool arguments and results on the earlier hop, between a member's app and Anthropic.